About 750 developers and quants (quantitative analysts) and more than 100 skills: these figures mark how far one regulated investment firm had scaled its setup for Claude Code. The setup consisted of a governed skills framework and a core data layer, and the firm was Man Group. Both numbers appear in the description of "Building signals that trade themselves," the session that Tushara Fernando gave at Code with Claude London.